A `/goal` condition in Claude Code, the text describing what must be true before Claude stops starting new turns, can be up to 4,000 characters long. To bound how long the goal runs, include a turn or time clause in the condition itself, such as `or stop after 20 turns`:

```text
/goal all tests in test/auth pass and the lint step is clean or stop after 20 turns
```